Singularity is what the nextflow-development skill's troubleshooting reference, in Anthropic's bio-research plugin, says to use in place of Docker on HPC systems that lack Docker. It is selected with a profile when an nf-core pipeline is launched:

```bash
nextflow run nf-core/<pipeline> -profile singularity ...
```

For Singularity cache issues, the reference sets the `NXF_SINGULARITY_CACHEDIR` variable and creates the directory that it names:

```bash
export NXF_SINGULARITY_CACHEDIR="$HOME/.singularity/cache"
mkdir -p $NXF_SINGULARITY_CACHEDIR
```